An Etsy seller with many sizes, colours or custom choices has to decide where each one belongs. A choice can become a variation, such as a size or colour with its own price and stock; it can become personalization, a field the buyer fills in; or it can become a separate listing. Sorting choices among these three is the job of `plan-options`, a skill in Variations & Personalization for Etsy, which is listed as a plugin in the Claude marketplace.